Halfway through a long language-tutoring session, a student upgrades to the advanced course. The app's developer wants the agent to know this from now on. His workaround is to prepend "[NOTE FROM APP]" to the student's next message, which mixes the app's voice with the student's.

Claude Managed Agents (beta, header `managed-agents-2026-04-01`) has an event for this: `system.message`. It appends system-level context to the session, and that context applies to the current turn and to later ones. It travels in the same SendEvents envelope as `user.message`, with a different `type`:

```json
{
  "events": [
    {
      "type": "system.message",
      "content": [
        { "type": "text", "text": "The student is now on the advanced course." }
      ]
    }
  ]
}
```

The agent's primary model must support the event. Claude Opus 4.8 and later and Claude Sonnet 5.5 and later do, among others. Claude Sonnet 5 does not.